An in-house lawyer's company usually contracts under one jurisdiction's law, but a new supplier's agreement names the law of another country. She wonders whether the usual review still holds.

The vendor-agreement-review skill in the commercial-legal plugin of Anthropic's claude-for-legal repository says it may not. The playbook positions that Claude applies, meaning the team's standard negotiating stances, reflect the jurisdiction recorded under `Governing law and venue` in this file:

```
~/.claude/plugins/config/claude-for-legal/commercial-legal/CLAUDE.md
```

Legal rules and enforceability vary materially by jurisdiction. When a deal implicates a different governing law or raises a choice-of-law question, the skill tells Claude to flag it in the review memo, because the analysis may not transfer as written. Her supplier agreement meets that condition, so the memo should carry the flag for her to weigh.